**Keeping a long prompt out of a shell script**

A developer building a recipe-planning assistant keeps its instructions in `prompt.txt`. Her setup script pastes the file into a request with `cat` and string substitution, and every quotation mark in the prompt breaks it.

Anthropic's `ant` command-line tool, which exposes Claude API resources as shell subcommands, can load the file itself through an `@file` reference. Inside a request body passed on stdin, or inside a structured flag value (a flag that takes YAML or JSON), a string that starts with `@` is replaced by the contents of the file it names. The value should be quoted.

```sh
ant beta:agents create --name "Recipe Planner" --model '{id: claude-sonnet-5-6}' <<'YAML'
system: "@./prompt.txt"
YAML
```

The agent's `system` field receives the text of `prompt.txt`. The substitution is dependable in those two places only, since some plain scalar flags send `@path` exactly as written.